Instead of copying each Claude model's limits into a config file, a developer can fetch them in code. The values `max_input_tokens` and `max_tokens` give the token limits, and a `capabilities` object describes what the model supports, with all three returned for every model that is available. They come from the List Models endpoint of the Models API, which appears in the API reference as the `models/list` method.